Claude Opus 4.8 was the production default for the most complex work on Eve Legal's platform at the time of Anthropic's case study on the company. Eve, which serves plaintiff-side law firms, divided tasks between two Claude model families. Its hardest scenarios and its long, multi-turn tasks were routed to Claude Opus, while lighter extraction work went to Claude Sonnet.